**How skill bodies reach the model in anthropics/commerce-agents**

Skill bodies stay out of the static prompt in the reference commerce agents of anthropics/commerce-agents, and one set of skill directories serves each way of running them. A hosted manifest names those directories in `agent.yaml` under `skills[]`. An Agent SDK deployment gets them linked into `.claude/skills/` by `ensure_project_skills`, with `SKILL_TOOL_ADAPTER` directing the model to the SDK's `Skill` tool. What the static prompt does carry is a name-sorted index built by `SkillRegistry.index_block`, and a single body is returned on demand by the `load_skill` tool.